**Q: How do I stop the follow-up suggestions in the Claude Code chat panel in VS Code?**

Search VS Code's settings for `claudeCode.promptSuggestions` and uncheck it. This Claude Code extension setting decides whether a suggested next prompt appears in the prompt box after Claude replies, and its default is `true`.

Unchecking the box turns suggestions off for new sessions and for sessions you reopen. The setting requires v2.1.326 or later, so an older install needs an update first. One reason to switch it off is cost: every suggestion runs a short background request that counts toward plan usage limits or API costs.